**Q: I'd like an overall picture of the work queue for one of my environments in the Claude API, rather than looking at items one by one. Is there an endpoint for that?**

There is. The Claude API's beta Environments Work endpoints include Get Queue Statistics, which returns statistics about the work queue for an environment:

```
GET /v1/environments/{environment_id}/work/stats
```

The path takes the `environment_id` and no `work_id`, because the call covers the environment's queue as opposed to one work item. It is separate from List Work Items, `GET /v1/environments/{environment_id}/work`, which lists the work items in the environment, and from Get Work Item, which returns detailed information about one of them.